A developer at a freight company, Tomasz, is giving an agent a shipment lookup of his own making. He needs to describe which inputs the lookup accepts and which ones must always be supplied.

The beta Claude Managed Agents API describes a custom tool's input parameters with a JSON Schema, typed as `BetaManagedAgentsCustomToolInputSchema`. The object has three fields. `type` is always `"object"`. `properties` is an optional map and may be null. `required` is an optional array of strings and may also be null.

```json
{
  "type": "object",
  "properties": {
    "shipment_id": {},
    "carrier": {}
  },
  "required": ["shipment_id"]
}
```

Tomasz puts his two parameters under `properties` and names the mandatory one in `required`. Only `type` is non-optional, so `{"type": "object"}` alone also fits the shape.